**Where a block sits decides whether Claude API version `2026-10-21` accepts it**

A Messages API conversation is a list of messages. Each message has a role (such as `user` or `assistant`) and content made of blocks. Version `2026-10-21` checks two block features against the role of the message that holds them: documents and citations.

*Documents.* A `document` block placed directly in an `assistant` message makes the request fail with a 400 error, so a standalone document belongs in a `user` message. Nesting is treated differently. When Claude has returned a web fetch tool result with a document inside it, that result can be sent back unchanged, because a document wrapped in another block is still accepted.

*Citations.* The word covers two separate things. One is the `citations` array on a `text` block. The other is the setting `"citations": {"enabled": true}` on a document or a search result. The setting is unaffected by the new version. The array depends on role:

- On a `text` block in an `assistant` message, such as an earlier reply from Claude that is being resent, it is accepted.
- On a `text` block in a `user` message, a non-empty array returns a 400 error. This also holds for text blocks inside a `search_result` block. Remove `citations` from those blocks.

*A third rule, unrelated to role.* The same version also answers with a 400 error when a request includes `temperature`, `top_p` or `top_k`.

All three rules apply to `POST /v1/messages`, to token counting, and to each request in a Message Batch created with `2026-10-21`.